**Thinking blocks as the carrier of progress notes**

Thinking blocks are where the notes written between tool calls come back on those Claude models that write progress updates. Only some models do this, and the Thinking documentation for Claude Platform lists them. The distinction affects one latency technique: instructing a Claude API agent to stop commenting between tool calls when no one reads the comments. Since the notes are delivered differently depending on the model, review the target model's specific behavior and migration guidance before adding such an instruction, and then test it on an eval.